**QuickstartClient at run time**

QuickstartClient, the C# example client for the Model Context Protocol (MCP), goes through four stages when it runs. It connects to the MCP server specified on the command line, as in `dotnet run -- path/to/server.py`. It lists the tools available on that server. It starts an interactive chat session in which the user enters queries and gets responses from Claude. Finally, it exits the session when the user is done.